**Sending Claude a picture that only exists on my laptop**

*So I've got a JPEG sitting in a local folder, with no link to it anywhere online. How do I get it into a Claude API request from Python? I thought requests were just JSON.*

They are, and JSON is text, so the image has to be written as text too. Base64 is a way to write any file as text. With no public URL the API has nowhere to fetch the image from, so you can put the image in the request itself. Open the file with `"rb"`, encode it, and place the result in the `data` field. `media_type` states the image's format.

```python
import base64

with open("vision-example.jpg", "rb") as f:
    image_data = base64.standard_b64encode(f.read()).decode("utf-8")

content = [
    {
        "type": "image",
        "source": {
            "type": "base64",
            "media_type": "image/jpeg",
            "data": image_data,
        },
    },
    {"type": "text", "text": "How many birds are in this picture?"},
]
```